**XML tags as boundaries in a Claude prompt**

A production prompt rarely holds one kind of text. It may combine instructions, background context, examples and variable inputs that change with each request. XML tags, paired markers such as `<input>` and `</input>`, show where one kind of content ends and the next begins. They help current Claude models (Claude 4.6 and later models and Claude Haiku 4.5) parse such mixed prompts unambiguously, and giving each type of content its own tag reduces misinterpretation. Typical names are `<instructions>`, `<context>` and `<input>`.

Two practices govern the tags. Names should be descriptive and stay consistent from one prompt to the next. Tags should also nest wherever the content has a natural hierarchy.

Examples are one case of nesting. Each goes in an `<example>` tag, and several sit together inside `<examples>`, which lets Claude tell them apart from the instructions:

```xml
<examples>
  <example>{{FIRST_EXAMPLE}}</example>
  <example>{{SECOND_EXAMPLE}}</example>
  <example>{{THIRD_EXAMPLE}}</example>
</examples>
```

A set of documents is another case. The outer `<documents>` tag holds one `<document index="n">` per item, and each of those contains a `<source>` subtag, any other metadata, and a `<document_content>` subtag with the text. The task comes after the closing `</documents>` tag:

```xml
<documents>
  <document index="1">
    <source>annual_report_2023.pdf</source>
    <document_content>
      {{ANNUAL_REPORT}}
    </document_content>
  </document>
  <document index="2">
    <source>competitor_analysis_q2.xlsx</source>
    <document_content>
      {{COMPETITOR_ANALYSIS}}
    </document_content>
  </document>
</documents>

Analyze the annual report and competitor analysis. Identify strategic advantages and recommend Q3 focus areas.
```

The names in double braces are placeholders for the actual text.